**Keeping an event consumer working when advisor policy shifts**

An event consumer that assumes advice always arrives as text can crash later with no API change to warn of it. In Claude Managed Agents, a beta using `managed-agents-2026-04-01`, an Anthropic policy decides whether an advisor model's guidance is readable, and that policy may change independently of the API. The safe design gives withheld advice an ordinary code path, for example rendering a short marker in place of the missing words. In practice the consumer handles `{"type": "redacted"}` blocks as routinely as it handles `text` blocks.